**Does cURL pick up `ANTHROPIC_AUTH_TOKEN` once I export it?**

*Exported the variable. Am I done with auth for EFS bucket setup, or is there more to type?*

There is one more thing to type. In a cURL request for Enterprise Frontier Safeguards (EFS, in beta) customer-owned storage setup, you present the token yourself as a bearer token, with the value read from the variable:

```bash
-H "authorization: Bearer $ANTHROPIC_AUTH_TOKEN"
```

The variable should hold an access token with the `org:admin` scope, from an account that has the admin role. It's a short-lived token, so on a 401 error, get a new one and update the variable. For Google Cloud Storage setup through the Admin API, send `anthropic-version: 2026-10-21` and `anthropic-beta: efs-2026-10-01` on the same request.